**Earlier thinking blocks on Claude Opus 5.6**

Thinking blocks from earlier turns, meaning the reasoning the model wrote previously in a conversation, remain in context on Claude Opus 5.6. They are counted as input tokens. Claude Opus 4.1 behaves differently: it strips those blocks out. A multi-turn application migrating from Claude Opus 4.1 should account for this additional input.